The 5.2 models, Claude Fable 5.2 and Claude Mythos 5.2, sit at opposite extremes in the two roles of the Claude API's beta advisor tool. As executors, performing the task, they have the narrowest choice of any listed model: the advisor must be `claude-mythos-5-2` or `claude-fable-5-2`. As advisors, giving strategic guidance, they have the widest reach, since each executor in the compatibility lists supports both of them. Either model may advise itself or the other.